**Halving per-token cost for high-volume production traffic**

A production service that sends a large volume of Claude API requests can pay half the per-token rate of the default model, `claude-opus-5-6`. Input drops from $4.00 to $2.00 per 1M tokens, and output drops from $20.00 to $10.00 per 1M tokens. The model with those lower rates is Claude Sonnet, the choice for high-volume production workloads, requested in the Python SDK with `model="claude-sonnet-5-6"`.